**Effective organization settings**

Effective organization settings is the Claude Compliance API's companion to the directory endpoints. The directory endpoints report organizations, users, roles, and groups, while this endpoint reports the settings actually in force for one organization, in three categories: data privacy, security, and capabilities. It works on a single organization at a time and requires a Compliance Access Key that has the `read:compliance_org_data` scope.